An off-the-shelf JSON Schema validator should handle Model Context Protocol (MCP) tool schemas with no MCP-specific changes, so that existing tools and existing JSON Schema experience carry over. OpenAPI 3.1 is built on JSON Schema 2020-12, and adopting that version puts MCP in step with this industry standard. These aims belong to SEP-2106, which was created 2026-01-06 and has reached Final status.